Calling `get_order`, `check_return_eligibility` and `create_return` became the main agent's own job once the separate returns subagent was folded into it, with a returns skill that is loaded only on demand. That restructuring is the first fold, labelled v1, in the recorded example run of the support-desk example in anthropics/single-agent-loop-kit, a GitHub repository from Anthropic. The run took place on 2026-10-08.